**Q: Request and response format for the Cobrowse token endpoint?**

In the zoom-cobrowse-sdk skill (partner-built Zoom plugin, `anthropics/knowledge-work-plugins`), the token endpoint for the Zoom Cobrowse SDK accepts a POST with a JSON body of three fields. `role` is 1 for a customer and 2 for an agent, and `userId` and `userName` identify the person. The response is a JSON object whose `token` field holds the JWT.

```javascript
// POST https://YOUR_TOKEN_SERVICE_BASE_URL
{
  "role": 1,           // 1 = customer, 2 = agent
  "userId": "user123",
  "userName": "John Doe"
}

// Response
{
  "token": "eyJhbGciOiJIUzI1NiIs..."
}
```

Customer and agent pages send the same request shape, with the `role` value selecting which kind of token comes back.